Ravi maintains a built-in Claude Code plugin and wants to record how each use of a feature turned out. He attached an explanation to every outcome, including the successful ones, and the successful ones are being rejected.

In Claude Code's `telemetry` mod, a feature's use is marked with this call:

```
$.telemetry.mark({ feature, kind, reason?, props? })
```

The `kind` takes one of three values: `ok`, `sad` or `bad`. Whether `reason` belongs depends on that value. It is required when `kind` is `sad` or `bad`, and it is refused when `kind` is `ok`. A `reason` is a snake_case token rather than a sentence.

Ravi's fix is to drop `reason` from the `ok` marks and keep it on the other two. A mark that breaks the rule either way is refused before anything is queued.